**I'd love for my Claude agent to put together a report every weekday morning. Can a deployment handle timing like that, and can I tell when it last ran?**

Yes to both. A deployment in the Claude Managed Agents beta is a configured instance of an agent, and it has an optional `schedule` that can be a cron schedule with an expression and a time zone. The expression `0 9 * * 1-5` covers weekday mornings. The deployment object returned by the Claude API also reports `last_run_at` and an `upcoming_runs_at` array of timestamps:

```json
"schedule": {
  "expression": "0 9 * * 1-5",
  "timezone": "America/Los_Angeles",
  "type": "cron",
  "last_run_at": "2026-03-16T16:00:09Z",
  "upcoming_runs_at": [
    "2026-03-17T16:00:00Z",
    "2026-03-18T16:00:00Z"
  ]
}
```

Here the schedule's time zone is `America/Los_Angeles`, while the reported timestamps are written in UTC with a `Z` suffix.